**Walkthrough: following one Safety Case through EFS storage**

Suppose a Safety Case is delivered to your bucket under Enterprise Frontier Safeguards (EFS), currently in beta. Tracing it shows what each party can see.

1. **Open the case.** You'll find identifiers and details: status, timestamps, policy categories, any enforcement action taken, and references to related Transcripts. You won't find the prompt or the response.

2. **Use the references.** Transcripts are the readable copies of prompts and responses. Your team can read them. Anthropic's identities can't read Transcripts in your bucket.

3. **Write your side.** A Safety Case Response comes from your team. Anthropic can read it, along with the Safety Case itself, in your bucket; with Amazon S3, that read access goes through the review role. Anthropic's identities can't write a Safety Case Response or alter one.

4. **Know the category.** Safety Cases, Safety Notices, and Safety Case Responses together make up Safety Correspondence. Both your team and Anthropic can read this category, and it never contains prompts or responses.

5. **Account for Anthropic's record.** Your bucket isn't the only place this correspondence exists. No matter where Safety Cases are delivered, Anthropic also maintains a record of Safety Correspondence that authorized Anthropic personnel can read. Prompts and responses aren't part of that record either.

At the end of the trace, the case and your response are visible to both sides, while the readable request text in the bucket's Transcripts is readable by your team and not by Anthropic's identities.